Can an existing Claude Platform workspace be repointed at a fresh user profile when an end customer stays with you after an erasure request? It can't, and its files and other data can't be moved to a different workspace either. The new profile needs a new workspace, and the customer's Claude API requests should be running there before you permanently archive the old workspace and delete the old profile. The fixed setting behind this order is the workspace's attached user profile.